Graduate students in a genomics lab want Claude Code to help with their analysis scripts. The university's computing group says requests go through its proxy to Google Cloud's Agent Platform, and it hands over a URL, a project ID and a region.

That proxy is an LLM gateway, and Claude Code needs five variables to route and authenticate through it. In Bash or Zsh:

```bash
export ANTHROPIC_VERTEX_BASE_URL=https://llm-gateway.example.com/vertex
export ANTHROPIC_VERTEX_PROJECT_ID=your-gcp-project-id
export CLAUDE_CODE_SKIP_VERTEX_AUTH=1
export CLAUDE_CODE_USE_VERTEX=1
export CLOUD_ML_REGION=us-east5
```

The students replace the URL, project ID and region with the values they were given. The project ID and region matter even with a gateway in the middle, since Claude Code puts both in the path of each request it sends there. `CLAUDE_CODE_SKIP_VERTEX_AUTH=1` tells Claude Code not to sign requests with Google Cloud credentials, which the gateway holds. A gateway that requires its own token also needs `ANTHROPIC_AUTH_TOKEN`.